**Following along with the same model as the lessons**

Nadia is a backend developer learning to use Claude through Amazon Bedrock. She has started Claude Academy's "Claude with Amazon Bedrock" course and wants her practice runs to match the lessons. With three model families on offer, Opus, Sonnet and Haiku, she isn't sure which one the examples were built on.

The examples in the "Claude with Amazon Bedrock" course use Claude Haiku 4.5, so that is the model for Nadia to select as she follows along. Haiku is Claude's fastest family, optimized for speed and cost efficiency rather than maximum intelligence.

The course's choice doesn't settle what she uses in her own project. All three families share core capabilities such as text generation, coding and image analysis. She can later choose Claude Sonnet when she needs balance, or Claude Opus when intelligence is the top priority.